**Before I roll out the Tines 3B connector, I want to check something. My understanding is that Claude can look things up freely but will stop and ask before it deletes or changes anything. Have I got that right?**

That matches how the Claude marketplace listing describes it. In the Tines 3B connector, read-only tools can run without per-call confirmation, so a lookup need not be approved each time. Actions that change or delete data are flagged, and Claude asks you first before carrying them out. The dividing line is whether an action only reads from your 3B tenant or alters the data in it.